**Printing a per-model cost report in TypeScript**

*What are the field names inside `modelUsage`? I want to log cost and tokens for each model from a Claude Agent SDK run.*

`modelUsage` on the result message maps each model name to its usage, so iterate over it with `Object.entries` inside your `query()` message loop:

```typescript
if (message.type === "result") {
  for (const [modelName, usage] of Object.entries(message.modelUsage)) {
    console.log(`${modelName}: $${usage.costUSD.toFixed(4)}`);
    console.log(`  Input tokens: ${usage.inputTokens}`);
    console.log(`  Output tokens: ${usage.outputTokens}`);
    console.log(`  Cache read: ${usage.cacheReadInputTokens}`);
    console.log(`  Cache creation: ${usage.cacheCreationInputTokens}`);
  }
}
```

These names are camelCase, unlike `input_tokens` and `output_tokens` on `usage`. Treat `costUSD` as a client-side estimate that the SDK computes locally from a price table. It isn't authoritative billing data and can drift from what you are charged, so don't bill end users or trigger financial decisions from it.